**Q: We're on AWS and buy model access through Bedrock. Can I still use Anthropic's open-source commerce agent code, or is it tied to the first-party API?**

You can use it. Claude for commerce, the open-source blueprint for a customer-facing shopping agent and an operator-facing merchant agent, implements each agent on three runtimes. Two of them, the Messages API runtime and the Claude Agent SDK runtime, can target any of these:

- the Claude API
- Amazon Bedrock
- Claude Models on Google Cloud (Google managed)
- Microsoft Foundry
- your own gateway

For Bedrock, choose either of those two runtimes. The deployment guide in the repository at github.com/anthropics/commerce-agents shows where each path selects its platform and which model ID format each one expects.